A construction estimating app has eleven functions related to concrete, and its assistant on `claude-opus-5-6` finds functions through Claude Platform's tool search tool. Reading the logs, the developer sees one search for concrete bring back only five matches and suspects that the other definitions were dropped.

Five is the default. When Claude runs a tool search, the Claude API returns the matching tools as `tool_reference` blocks, each standing for a discovered tool, up to 5 by default. Claude can set a `limit` in its search input to change that number, so the value is part of Claude's search call.

The developer leaves the setup alone: every definition stays in `tools`, the on-demand ones marked `defer_loading: true`, beside `tool_search_tool_regex_20251119` or `tool_search_tool_bm25_20251119`. The API expands the returned references into full definitions. Tool search is available on Claude 4.5 and later models.